**The `shell` field on Claude Code command hooks**

`shell` is an optional field that selects which shell runs a Claude Code command hook. The value `"bash"` means Git Bash on Windows and `sh` on macOS and Linux, and `"powershell"` means PowerShell. The default is `"bash"`, except on Windows without Git Bash installed, where it is `"powershell"`. Hooks spawn PowerShell directly, so `CLAUDE_CODE_USE_POWERSHELL_TOOL` isn't required. When the handler sets `args`, the executable is spawned with no shell and `shell` is ignored.